Whether a member of a Claude Team, Enterprise or Console organization with single sign-on can still log in by email depends on whether the organization has made SSO mandatory. While it stays optional, the person may pick "Continue with email" or go through SSO, as they prefer. Once an administrator turns on the requirement for Claude or for Console, logging in to that product has to go through "Continue with SSO."